**`read` and repository skills**

The `read` tool does more than open files when a GitHub repository is mounted in Claude Managed Agents (beta). An agent that has `read` loads skills from the repository's `.claude/skills` directory and takes them as agent instructions. No review step stands between those files and the agent. Whoever can write to that directory can therefore supply instructions, whichever other tools the agent holds, so mount only repositories you trust.